The ap-processor skill in Anthropic's small-business plugin limits how vendor statements are used: they are "for finding gaps, not for creating entries." It tells Claude never to create a bill from a statement line. The reason is that such a line has no invoice detail, no line items and no tax breakdown, and entering one produces an entry that nobody can audit later.